**Why would I get `at capacity` when I'm only replacing a connect token? I'm not adding a host to our Claude Enterprise MCP tunnel, it's the same Docker Compose install.**

On Docker Compose, the switch briefly runs a second tunnel client beside the old one, so the tunnel has to be below its tunnel client limit when you start.

When the second client logs `at capacity`, remove it from the shell where you ran the switch. There `NEW` holds the second client's container ID:

```bash
docker logs "$NEW"
docker rm -f "$NEW"
```

Next, follow the procedure called "The tunnel is at capacity" before you retry. The old client keeps serving. If you can't correct the problem immediately, store the old token in `data/connect-token` again, because the old client reads that file on a restart.